Tamika Vu's company reaches Claude through Claude Platform on AWS, and her terminal holds temporary AWS credentials: an access key, a secret key and a session token. She needs to remove an obsolete skill and wonders how to authenticate the call.

On Claude Platform on AWS, the Delete Skill request (from the beta API reference) goes to a regional `aws-external-anthropic` host and is signed with AWS SigV4 through curl's `--aws-sigv4` option:

```bash
curl https://aws-external-anthropic.$AWS_REGION.api.aws/v1/skills/$SKILL_ID \
    -X DELETE \
    -H 'anthropic-version: 2026-10-21' \
    --aws-sigv4 "aws:amz:$AWS_REGION:aws-external-anthropic" \
    --user "$AWS_ACCESS_KEY_ID:$AWS_SECRET_ACCESS_KEY" \
    -H "x-amz-security-token: $AWS_SESSION_TOKEN" \
    -H "anthropic-workspace-id: $ANTHROPIC_AWS_WORKSPACE_ID"
```

Her access key and secret go in `--user`, the session token goes in `x-amz-security-token`, and the workspace is named in the `anthropic-workspace-id` header. The region appears both in the hostname and in the signing string.